**What counts as untrusted input for a desktop agent? Just webpages, or more?**

Everything on the screen counts, and that includes window titles and clipboard text. With the computer toolset (beta, Python and TypeScript Claude SDKs), what's on the screen steers Claude's next action on the supported models, such as `claude-opus-5-6`. A page can attempt to make Claude type into the wrong window or trigger an action with real effects, and so can a notification.

Your own code should follow the same rule: don't run on-screen content, and don't pass it on unchecked. If your driver reads a window title or the clipboard and another part of your system consumes it, check it first. This step is up to your driver and deployment, since the SDK doesn't apply it.